Preserved thinking, on the Claude models that have it, binds a thinking block to its context. The block, which holds Claude's reasoning and is sent back to the Claude API on later requests, is tied to three things that precede it: the system prompt, the tools and the earlier messages. This tie applies in addition to the general rules for returning thinking blocks unchanged.